Whether a team works on Microsoft Foundry, Claude Platform on AWS, the Claude API itself, or Claude Models on Google Cloud (either Anthropic managed or Google managed), continuing a paused turn is a beta capability on each of those platforms. The capability is called Resumable Messages, and the beta header that goes with it is `resumption-2026-10-08`.